**Can `addTool` be called more than once on `AgentCreateParams.builder()`? I want a claude-opus-5-6 Managed Agent with both the standard agent toolset and GitHub's MCP tools.**

Yes, one `addTool` call per toolset. This beta Claude Managed Agents definition in the Anthropic Java SDK has both, with the web tools switched off:

```java
var agent = client.beta().agents().create(AgentCreateParams.builder()
    .name("GitHub Assistant")
    .model(BetaManagedAgentsModel.of("claude-opus-5-6"))
    .addMcpServer(BetaManagedAgentsUrlMcpServerParams.builder()
        .name("github")
        .url("https://api.githubcopilot.com/mcp/")
        .build())
    .addTool(BetaManagedAgentsAgentToolset20260401Params.builder()
        .addConfig(BetaManagedAgentsWebFetchToolConfigParams.builder().enabled(false).build())
        .addConfig(BetaManagedAgentsWebSearchToolConfigParams.builder().enabled(false).build())
        .build())
    .addTool(BetaManagedAgentsMcpToolsetParams.builder()
        .mcpServerName("github")
        .build())
    .build());
```

The first `addTool` supplies the agent toolset, `BetaManagedAgentsAgentToolset20260401Params`, and the second supplies the MCP toolset for the server named `github`. Agents are persistent, so run this once in setup, store `agent.id()`, and put the GitHub credentials in a vault that the session attaches.